During code review, Dmitri notices that a colleague's meeting bot does its slow audio processing inside the function that receives each chunk of sound, and shuts the whole library down from the handler that notices the meeting has ended. He wants to know whether either choice is safe.

The Zoom plugin's `meeting-sdk/linux` skill advises against both. In the Zoom Meeting SDK for Linux, callbacks execute on SDK threads, and the skill draws four rules from that. Heavy operations should not run inside callbacks. `CleanUPSDK()` should not be called from within a callback. Data should be passed through thread-safe queues. Shared state should be protected with mutexes.

For Dmitri's review, that means the audio callback should place data on a thread-safe queue for processing elsewhere, and the `CleanUPSDK()` call should move out of the callback.